`try`/`except` around `client.messages.stream()` is the error-handling pattern for streams in the Claude API Python SDK. The `try` encloses the entire `with` block, and three handlers follow. `anthropic.APIConnectionError` means the connection was lost, so retry. `anthropic.RateLimitError` means the request was rate limited, so wait and retry. `anthropic.APIStatusError` is reported through `e.status_code`.

```python
try:
    with client.messages.stream(
        model="claude-opus-5-6",
        max_tokens=64000,
        messages=[{"role": "user", "content": "Write a story"}]
    ) as stream:
        for text in stream.text_stream:
            print(text, end="", flush=True)
except anthropic.APIConnectionError:
    print("\nConnection lost. Please retry.")
except anthropic.RateLimitError:
    print("\nRate limited. Please wait and retry.")
except anthropic.APIStatusError as e:
    print(f"\nAPI error: {e.status_code}")
```